An esports tournament organizer routes chat questions to `claude-haiku-4-5-20251001` and bracket planning to `claude-fable-5-1`. Both share 150 functions. The developer has seen on-demand function loading demonstrated only with an Opus model and wonders if these two must keep the full list in context.

Both models support Claude Platform's tool search tool, which lets Claude search the catalog and load just the definitions it needs. Support in these families covers:

- **Fable:** `claude-fable-5-2`, `claude-fable-5-1`, `claude-fable-5`
- **Mythos:** `claude-mythos-5-2`, `claude-mythos-5-1`, `claude-mythos-5`, `claude-mythos-preview`
- **Haiku:** `claude-haiku-5-5`, `claude-haiku-4-5-20251001`

Each route includes a search entry such as `tool_search_tool_bm25_20251119` in its `tools` list, keeps that entry non-deferred, and marks the functions that should load on demand with `defer_loading: true`.